**Removing a Skill and all its versions with the C# SDK's beta service**

Deleting a Skill that still had versions was once refused by the beta Skills service of the Anthropic C# SDK. On 2026-08-27, release 12.44.0 lifted that restriction: a single delete call took the Skill and all of its versions at once. The result came back as a `BetaDeletedSkill`, which replaced the earlier `SkillDeleteResponse` type. The method that behaves this way is:

```text
client.Beta.Skills.Delete()  -> BetaDeletedSkill
```